A small law-school study tool lets students launch a case-background agent on Claude Managed Agents. Its developer polls each job from a timer and kills anything that looks expensive, but the timer sometimes fires too late.

Claude Managed Agents has a built-in hard stop for this: the session budget, a dollar cap on what one session can spend at list cost. The amount is given in cents, so a $5 ceiling is written as "500". Once spend reaches the cap, the session pauses and reports `stop_reason: budget_reached`.

The pause comes at the cap or a fraction past it, which means the final figure can land slightly above $5. If the tool must stay under an exact amount per job, the developer should set the budget a little below that amount.